Merging duplicate records, adding notes, and managing tags and attachments are among the tasks Claude can do on candidate data in Greenhouse. It can also search and update candidates, track education and employment history, and work with prospect pools. The Claude marketplace groups these abilities under the heading "Candidates and prospects" in its listing for the official Greenhouse MCP server, which connects Claude to a Greenhouse recruiting workspace.